**Three courses, one member: how many records?**

A current member who takes three Claude Academy courses, all counting toward your organization, has three records, one for each course, and never a second record for the same course. Such a record is called an enrollment. People who are no longer members, and courses that count toward some other account, fall outside the list. The Admin API call that produces this list is:

```
GET /v1/organizations/academy/enrollments
```